Helena's on-call agent should wake only for top-severity incidents on one service. Her workaround exposes the incident list as an MCP resource and re-reads it whenever `notifications/resources/updated` fires. She cannot filter, and she cannot catch up after a disconnect.

Those limits are why the Model Context Protocol Events extension (SEP-3415, created 2026-10-05, Final) defines a new `events/*` primitive and does not extend resource subscriptions. Resources are content-addressed, meaning a URI maps to a representation, and they have no parameters or cursors. Adding filter arguments, replay and three delivery modes would distort that model more than a parallel primitive costs.

With Events, Helena's server lists an event type such as `incident.created`, and her client subscribes with `(name, arguments)` and resumes from a cursor where replay is offered. Folding resource subscriptions into events later remains an open question.